The reference solution check in an eval audit asks whether each case ships with at least one gold answer, meaning a reference answer, that actually passes the grader. Spot-check it by running the reference through the grader. The check helps interpret zero scores: a case with a 0% pass rate across all variants is more often broken than hard.